**Q: A colleague told me Claude can get a phone number ready for texting through Bird just by chatting with it, registration included. True?**

Yes, that matches what Bird says in its Claude marketplace listing. Using the Bird plugin, Claude can buy a phone number, get it verified for texting, and register the 10DLC campaign behind it, which is part of the compliance work attached to the number. For voice, Bird says Claude can set up a SIP trunk, the connection Bird places calls on, and prove the caller ID with a real verification call. Bird's summary of these abilities is "Addresses, numbers, trunks, and the compliance behind them — acquired in conversation."